Field by field is how the Claude Console agent builder guides a developer through an agent definition for Claude Managed Agents (beta). The fields are:

- **Model and system prompt:** choose a model and write the prompt in a full-width editor.
- **MCP servers:** add remote MCP servers by URL.
- **Tools:** select a pre-built agent toolset and MCP tools.
- **Skills:** attach Anthropic or custom skills from the organization's library.